Zener is a domain-specific language for describing printed circuit board (PCB) schematics, and it is built on top of Starlark. Diode Computers, a company that designs and manufactures custom circuit boards with AI, develops and maintains it. Diode also develops and maintains pcb, which uses the Zener language to provide automations on top of KiCad.